**`route.abort("blockedbyclient")` in a Playwright-based driver**

`route.abort("blockedbyclient")` is the Playwright call a browser toolset driver (beta, Anthropic Python and TypeScript SDKs) uses to stop an intercepted request. Here `is_allowed` / `isAllowed` is the function your URL policy uses, returning true for permitted URLs.

```python
class MyBrowser(BetaAbstractBrowserToolset20260801):
    ...

    # Register with context.route("**/*", self._guard)
    def _guard(self, route):
        if not is_allowed(route.request.url):
            return route.abort("blockedbyclient")
        route.continue_()
```

```typescript
await context.route("**/*", (route) =>
  isAllowed(route.request().url()) ? route.continue() : route.abort("blockedbyclient")
);
```

In both languages `context` is a Playwright browser context. WebSocket handshakes, service-worker requests and redirect hops never reach this hook.